Which browser and operating system a login uses, roughly where it comes from, when it was last updated, and whether it is the one in use at this moment: Claude reports these four details for the logins on an account. They appear in each entry of the Active sessions list in Settings > Account, which the updated Settings layout names "Where you're logged in."